**Q: A teammate insists that streaming with tools in the Anthropic Python SDK always means writing our own loop. True? What would we be signing up for?**

No. The Python tool runner streams too, when you pass `stream=True` to `client.beta.messages.tool_runner(...)`. A hand-written loop is for the case where you are not using the runner and still need per-token streaming with tools:

```python
while True:
    with client.messages.stream(
        model="claude-opus-5-6",
        max_tokens=64000,
        tools=tools,
        messages=messages,
    ) as stream:
        for event in stream:
            ...  # display output
        response = stream.get_final_message()
    # stop reasons, validation, tool execution, history
```

Set `"eager_input_streaming": True` on each user-defined tool in `tools`. Your application then owns three jobs. It validates tool inputs, because the server does not validate eagerly streamed ones. It branches on `response.stop_reason`. It also appends the assistant turn and the tool results to `messages` before the next request.